**Decision record: four engineering choices at Cove**

Cove is a visual workspace where users work with an AI on shared cards. Its customer case study on claude.com records how the team approached several design questions.

**Which model provider?** The team began with doubts, and co-founder Stephen Chau said it was initially uncertain whether large language models could support its product vision. Cove evaluated various models and chose Claude, which according to the case study consistently outperformed alternatives in Cove's testing.

**One model or two?** Cove required advanced reasoning and fast response time together, so it used two models. Claude 3.5 Sonnet handled much of the core reasoning. Claude 3 Haiku handled real-time interactions, where speed and cost are key. Co-founder and engineering lead Mike Chu said that Claude 3 Haiku was triggered for quick suggestions immediately after Claude 3.5 Sonnet generated an answer.

**How to steer responses affordably?** Chu pointed to Claude's large context window (the amount of material a model can take in at once) and to prompt caching (storing part of a prompt for reuse) as key differentiators. He said the larger window allowed nuanced steering of responses in a cost-effective way. By his account, about 70% of Cove's prompt was cached, and most of that portion consisted of examples that drive good outcomes for users.

**How to reach users in their existing workflows?** Cove offers a browser extension called the Cove Sidebar. It too relies on Claude's large context window, and it lets users draw on Claude's reasoning ability alongside the workflows they already have.